**Qodo and the review gap in AI-assisted development**

AI coding tools let developers write code much faster. According to Anthropic's customer story on Qodo, most of this AI-generated code is not properly reviewed, tested or checked against company standards before it is deployed. Qodo, an Anthropic customer, works on closing that gap. It uses Claude to generate code, and also to automatically review, test and validate that all code meets production requirements, whether a human or an AI wrote it.

Avishay Bikowsky, Product Manager at Qodo, said the company's core goal was "to eliminate the speed-quality tradeoff in software development." As agentic coding tools grew popular, he said, Qodo saw a growing risk: "much of that code wasn't being properly reviewed, tested, or aligned with architectural standards."

The customer story describes the stakes in financial terms. It argues that tools meant to accelerate code generation can introduce quality risks costing enterprises millions if their output is not properly reviewed. The danger is sharper in high-risk environments such as payment systems or large-scale customer platforms, where the story says a single unreviewed bug could cascade into massive financial losses or security breaches.

Qodo's response covers the whole software development lifecycle, with Claude deployed in four products. Qodo Aware is for understanding codebases. Qodo Gen is an extension for the IDE, the integrated development environment in which a developer writes code. Qodo Merge reviews pull requests, the proposed changes submitted for review before they are merged. Qodo Command is an agent for the command-line interface (CLI).